A system prompt that names whichever Claude model answered last gets rewritten when routing changes, and the rewrite outlives the switch. A fallback banner behaves the same way. Both edit the conversation that replayed `thinking` blocks depend on, so preserved thinking breaks. Timing can mislead: if the switch was a downgrade, nothing is reported until Claude Fable 5.1 serves a turn again. Breaks triggered by a switch appear under the names `system_rerendered`, `tool_set_changed`, `tool_schema_changed` or `predecessor_missing`.